# Configuration Reference: What the dpa-review Skill Reads and Where It Writes

The dpa-review skill of Anthropic's privacy-legal plugin (anthropics/claude-for-legal) reviews Data Processing Agreements (DPAs). It draws on several sections of the team's configuration file, `~/.claude/plugins/config/claude-for-legal/privacy-legal/CLAUDE.md`.

| Section | Use in the review |
|---|---|
| `## DPA playbook` | It supplies the positions the DPA is compared against. |
| `## Privacy policy commitments` | It is read alongside the playbook, since the DPA can't contradict the privacy policy's promises. |
| `## Outputs` | It gives the path of the folder scanned for prior work. |
| `## Matter workspaces` | It determines whether matter-level context applies. |

The outputs scan happens before the review and targets the same counterparty or processing activity. Three kinds of result count. A `use-case-triage` result carries a risk rating and conditions that the review honors or explicitly departs from. A `pia-generation` output (a privacy impact assessment) may list risk mitigations the DPA has to implement. Earlier `dpa-review` outputs are the third kind.

The `Enabled` value under `## Matter workspaces` splits the behavior in two. At `✗`, which is the in-house default, the skill works from practice-level context and the matter machinery is invisible. When enabled without an active matter, the instruction to Claude is to ask: "Which matter is this for? Run `/privacy-legal:matter-workspace switch <slug>` or say `practice-level`."

Once a matter is active, its `matter.md` provides matter-specific context and overrides, and outputs go to the matter's folder:

```
~/.claude/plugins/config/claude-for-legal/privacy-legal/matters/<matter-slug>/
```

Files belonging to other matters are never to be read unless `Cross-matter context` is `on`.